**Uploading a Skill with a gcloud access token**

A team using Claude on Google Cloud (Anthropic managed) uploads a Skill with a token from the gcloud command line tool in the `Authorization` header. The project and workspace are written into the URL through `$ANTHROPIC_GOOGLE_CLOUD_PROJECT` and `$ANTHROPIC_GOOGLE_CLOUD_WORKSPACE_ID`:

```bash
curl https://claude.googleapis.com/v1/projects/$ANTHROPIC_GOOGLE_CLOUD_PROJECT/locations/global/workspaces/$ANTHROPIC_GOOGLE_CLOUD_WORKSPACE_ID/invoke/v1/skills \
    -H 'Content-Type: multipart/form-data' \
    -H 'anthropic-version: 2026-10-21' \
    -H "Authorization: Bearer $(gcloud auth application-default print-access-token)" \
    -F 'files[]=@/path/to/file'
```

The Skill's files go in the multipart field `files[]`, and the operation being invoked is the beta Create Skill endpoint.